Rafael, a team lead, learns that the `claude-code-plugins` marketplace in `anthropics/claude-code` is deprecated. He blocks out an afternoon to uninstall and reinstall every Claude Code plugin his laptop got from it.

Most of that work is unnecessary. Plugins already installed from `claude-code-plugins`, and the marketplace itself, can stay as they are, because they update from the `claude-plugins-official` repository.

Two plugins are exceptions. `ralph-wiggum` is now `ralph-loop`, with commands that start with `/ralph-loop:`; if those commands aren't available, he runs `claude plugin install ralph-loop@claude-plugins-official`. `claude-opus-4-5-migration` is retired, so he removes it with `claude plugin uninstall claude-opus-4-5-migration@claude-code-plugins`. Both commands run in the shell. If Rafael has neither plugin, he has nothing to clean up, and new plugins come from `claude-plugins-official`.